A market researcher named Declan wants his competitor-tracking agent on Amazon Bedrock to look things up online. He adds `web_search` to a `configs` entry in the agent's tool settings, and the update comes back with a 400 error.

The error is expected. `web_search` and `web_fetch` are not supported on Amazon Bedrock, and the beta Update Agent endpoint of Claude Managed Agents (`POST /anthropic/v1/agents/{agent_id}`) fails with a 400 error when a `configs` entry names either one. Declan has to remove that entry.

When he resends, he should include every tool he wants to keep. `tools`, the tool configurations available to the agent, is a full replacement with a maximum of 256 entries. Leaving it out preserves the current tools, and an empty array or null clears them:

```json
{"tools": []}
```